`retrieveMetadata` is the method on `client.files` that looks up a single upload in the Claude Files API. Its argument is the file ID as a string, and the awaited result is a metadata object with fields such as `filename` and `size_bytes`.

```typescript
import Anthropic from "@anthropic-ai/sdk";

const client = new Anthropic();

const meta = await client.files.retrieveMetadata("file_011CNha8iCJcU1wXNR6q4V8w");
console.log(meta.filename, meta.size_bytes);
```

This TypeScript call requires SDK 0.119.0 or later and sends no beta header. Amazon Bedrock and Google Vertex AI are excluded, as the Files API isn't offered there.